**Contents of the /demand-intake strategic block**

The strategic block of `/demand-intake`, the demand-letter intake skill in the litigation-legal plugin of Anthropic's claude-for-legal repository, is a set of six topics that follow the eight core questions. They are numbered 9 to 14:

9. Leverage and BATNA (a party's best alternative)
10. Downside tolerance
11. Tone posture
12. Settlement-communication posture
13. Privilege filters
14. Admission and accord-and-satisfaction risk

These topics come up when the demand is material or when the user passes `--full`.